Rafael's analytics MCP server shows `Needs a browser sign-in on <host>.` in his Claude Desktop SSH session. The remote machine runs Linux, and the server's entry in his computer's `claude_desktop_config.json` runs `mcp-remote` without an `env` block, which is the setup these steps cover.

In a terminal on the remote machine, he lists his `mcp-remote` processes:

```bash
pgrep -u "$(id -un)" -af '^[^ ]*node [^ ]*/mcp-remote '
```

For any line containing the server's URL, he runs `kill` with the PID at its start. In the same terminal he runs the server's command from the config file and leaves it running, for example:

```bash
npx mcp-remote https://mcp.example.com/mcp
```

He opens the link printed under `Please authorize this client by visiting:` in his computer's browser and approves. The `http://localhost:` URL that follows still has to be sent back to `mcp-remote` on the remote machine.